`DISABLE_COST_WARNINGS` is a Claude Code environment variable that disables cost warning messages when set to `1`. Like other Claude Code variables, it can be set in a shell, where it lasts for that terminal session, or in a settings file, where it applies every time `claude` runs. The shell form on macOS, Linux, or WSL is:

```bash
export DISABLE_COST_WARNINGS=1
claude
```